# Design Note: How Configuration Changes Reach a Running Claude Desktop App

On third-party (3P) deployments, managed configuration for Claude Desktop can come from two directions. Served configuration comes from a customer bootstrap endpoint. Device-managed configuration is the managed plist, the Windows policy registry, or the Linux managed-settings file. Version 1.46388.1 (2026-09-04) changed how often the app looks for changes, which changes prompt a restart, and how long a restart can wait.

**Detection.** The release added `configRecheckIntervalMinutes`, the interval at which a running app re-checks its managed configuration. Its range was 2 to 30 minutes, and leaving it unset meant 10 minutes. Before this version the app checked every 30 minutes. A served value for the key applied without a restart, and device management could set it too.

**Prompting.** Until this release, only changes served from the bootstrap endpoint produced a restart prompt. From v1.46388.1, a change to device-managed configuration while the app was running produced the prompt as well.

**Enforcement.** The prompt escalated to a required restart after `relaunchEnforcementHours`. The release raised that key's default from 1 hour to 24 hours and allowed it to be set from device management.

**Precedence.** One interaction matters for deployments that use both directions. A device-management profile that sets any app-behavior key takes precedence over a served `relaunchEnforcementHours`. Suppose the endpoint serves a 4-hour window and a profile sets some other app-behavior key. The profile wins for the restart window, so it should state `relaunchEnforcementHours` itself rather than rely on the served 4.